**Q: My MCP server just needs to hand over some data as background, such as file contents and a few database rows. Do I have to wrap that in a tool?**

There is a primitive built for this. Resources in the Model Context Protocol (MCP) are a server primitive consisting of data sources that provide contextual information to AI applications. File contents, database records and API responses are all examples of what a resource can hold.

A client retrieves a resource with the `resources/read` method, after discovering what is available through the `*/list` discovery methods. Tools serve a different purpose: they are executable functions invoked with `tools/call` to perform actions. A database server might therefore publish its schema as a resource while offering queries as tools.